**Q: What messages actually go back and forth when an MCP client reads a resource?**

It is one request and one result. In the Model Context Protocol (MCP), where a resource is data that a server exposes for inclusion in prompts, the MCP client sends a `ReadResourceRequest` with a URI that identifies the resource it wants. The MCP server answers with a `ReadResourceResult` that carries the data.

As an example, take a document server that exposes a resource at `docs://documents`. The client sends a `ReadResourceRequest` for `docs://documents`, and the server returns a `ReadResourceResult` containing the list of document names. What you get back depends on which URI you ask for.